**"Halted" was the wrong label**

A bookstore chain's buyer presses Halt during a review of publisher catalogs, and the app marks the review as over. Later, an event arrives saying that it has only just ended.

The app's Python SDK code for Claude Managed Agents (beta) sends this:

```python
client.beta.sessions.events.send(
    session_id,
    events=[{"type": "user.interrupt"}],
)
```

Sent with no `session_thread_id` (`sessionThreadId` in Java, `sessionThreadID` in PHP, `SessionThreadID` in C# and Go), or with the primary thread's ID, `user.interrupt` stops the agent's current turn. It ends no workflow run, which is the background execution of a program that the agent wrote to run many agents. Each run might pause or keep going. The events might not reveal which, and a paused run might still appear as running.

The app should mark the review as over only on `workflow_run.status_ended`, which still arrives when a run ends after the interrupt.